**Live sharing on a Claude dashboard: what do viewers actually get?**

*Some budget owners lack ledger access but need my Claude dashboard. Is live sharing safe to just switch on?*

Review it first. Live sharing is in beta, your organization has to allow it, and you have to turn it on. After that, everyone who can open the dashboard sees results from your connection, including people with no ledger access and anyone granted access later. Their view isn't limited to the charts: they can see everything a shared query returns, even data that isn't shown on the page. They can also change a query's parameters, and the query still runs with your access. Go through each chart's query before you enable live sharing.